**I'm going through what the Savri connector for Claude can do, and I care mostly about properties and conversion goals. What are the tools for those called?**

Each gets three tools in the Savri Claude Connector: one to list, one to create and one to delete. Properties are handled by `savri_list_properties`, `savri_create_property` and `savri_delete_property`. Conversion goals are handled by `savri_list_goals`, `savri_create_goal` and `savri_delete_goal`. The list tools use a plural noun in their names, while the create and delete tools use the singular. These six are part of the 15 tools that the connector for the Savri web analytics platform exposes to Claude.